**Our Claude API requests use the MCP connector, so there's an `authorization_token` sitting in the body. What happens to it in a preserved-thinking capture?**

It stays in the captured body, and the replay probe `drop_block_probe.py` sends it just as your harness did. The reason is that the connector's tools belong to what the preserved-thinking check compares: on models such as Claude Opus 5.5, each `thinking` block's `signature` records the tool set along with the system prompt and prior messages. Unlike the `x-api-key` and `Authorization` headers, which you simply never capture, this MCP server token travels with the request body. Handle it by recording the conversations with a test-scoped token, and rotate that token once you are finished.